A graduate student, Sofia, reads through add-ons from strangers carefully but installs anything with Anthropic's name on the catalog without looking. She reasons that the label means it can't touch much on her laptop.

Claude Code doesn't work that way. Plugin marketplaces, the catalogs that plugins are installed from, fall into three tiers by name: official (such as `claude-plugins-official`), community (such as `claude-community`), and third-party (all the rest). Whichever tier it comes from, an installed plugin can run code with her user privileges.

A plugin can carry hooks, which are commands Claude Code runs at points in its lifecycle, and MCP servers, which run alongside each session where the plugin is enabled. What it runs, it runs as Sofia. She should review a plugin before installing it, including one from an official or community marketplace.